Filling in the plan's approval block, reviewing flagged rule cards and toggling the progress display each have a short command in Anthropic's Code Modernization plugin for Claude Code. Approval uses `/modernize-sign`, rule-card review uses `/modernize-review-pane`, and showing or hiding uses `/modernize-panel`. All three belong to the plugin's live progress pane, an early-access view beside the transcript, and they are entered bare, with no plugin prefix in front.